**When a check that depends on Claude's review stops passing**

A **Claude Approvals** check on a GitHub pull request can stop passing for a spending reason when its policy needs Claude's review. Waiting for a reset is one remedy, and raising the cap is the other. The cap can be reached at either of two levels, the whole organization or a single repository. The setting responsible is Code Review's spend limit.